Generating test datasets, running an evaluation (eval) and grading with either a model or code are taught together in the Claude Academy course Claude with Amazon Bedrock. Two earlier lessons introduce prompt evaluation and describe a typical eval workflow. Once the lesson on code based grading is done, a 5-minute quiz follows, the second of the course's eight. These lessons and that quiz form the section titled "Prompt evaluations".